**Q: I'm reviewing a move from Claude Opus 4.5 to Claude Opus 4.8 and want Anthropic's detailed material on each, plus the versions around them. Which links do I need?**

Every one of these Opus versions comes with an individual system card, the document that describes that model in detail:

| Model | System card |
|---|---|
| Claude Opus 4.1 | https://www.anthropic.com/claude-opus-4-1-system-card |
| Claude Opus 4.5 | https://www.anthropic.com/claude-opus-4-5-system-card |
| Claude Opus 4.6 | https://www.anthropic.com/claude-opus-4-6-system-card |
| Claude Opus 4.7 | https://www.anthropic.com/claude-opus-4-7-system-card |
| Claude Opus 4.8 | https://www.anthropic.com/claude-opus-4-8-system-card |

For your comparison, start with the 4.5 and 4.8 rows. All five addresses share one shape, in which a hyphen replaces the dot of the version number.